A media group is spinning off its podcast transcription business, which calls Claude from an Azure subscription. That subscription is a linked cloud account, meaning the parent's Anthropic organization proved that it administers it so that its programs could apply there. An admin searches the Verification Portal for a way to hand the link to the new company, then considers linking the subscription to both organizations during the transition.

Neither plan works on Claude Platform. Only Anthropic can unlink an account or move it to another organization, and an account can be linked to one organization at a time. These rules hold for AWS accounts, Google Cloud projects, and Azure subscriptions alike. The move to the new company's organization has to be carried out by Anthropic, so the admin should plan the spin-off with that dependency in mind.